**Q: I'm new to Claude Code's self-hosted Agent Proxy. What is a "check", and is there one for every request?**

A check is a description of a request. The self-hosted Agent Proxy, which runs in your network, sends that description to Anthropic first and forwards the request afterward. It holds details such as the method, host, and path, and by default the query string and header values as well, with the `Authorization` value omitted.

The count isn't strictly one per request. Connections to the Anthropic API can work differently: a single check can cover a session's connections to the Anthropic API. A session here means the Claude Code process that does the work.